**Giving moderators just enough access in Google Cloud**

To get three moderators working quickly, the lead developer of a fan-fiction community is tempted to make them administrators of the whole bucket. A much narrower grant does the job.

The bucket is a Cloud Storage bucket connected as customer-owned storage for Enterprise Frontier Safeguards (EFS, in beta) on Claude Platform, where the customer's own team reviews Safety Cases. Reviewing takes list and read access to five folders inside the folder named after the Anthropic organization ID: `transcripts/`, `review-cases/`, `review-summaries/`, `review-notices/`, and `review-responses/`. Responding also takes permission to create files under `review-responses/`.

The setup file from the Claude Console doesn't give the team any of this access, so the developer grants it in Google Cloud IAM. Read access should be limited to those five folders, and create access to `review-responses/` alone.